**Letting Claude continue while my slow tool runs**

*New to tool use here. My custom test tool takes four minutes, and Claude just sits until I return something. Can I tell it "started, not done yet"?*

Yes, that's what async tools on the Messages API do, on Claude Opus 4.8 and newer models. As soon as the call comes in, start the job and reply in a `user` message with a `tool_result` block that has `"status": "running"`:

```json
{ "role": "user", "content": [
  { "type": "tool_result", "tool_use_id": "toolu_01", "content": "Started job 12. The tests are still running.", "status": "running" }
] }
```

That status makes the call async and leaves it open, so you can send the outcome later in another `tool_result` for `toolu_01`. Also declare the wait tool in `tools` as `{ "type": "wait_20261101", "name": "wait" }`.